Stuck at an airport gate with only a phone, a freelance photographer named Diego wants to hand Claude a task and cannot find where to begin. Claude Cowork, the product in which Claude works through a delegated job across connected tools, has a different entry point on each surface. On mobile, Diego opens Cowork from the sidebar of the Claude app for iOS and Android. Later, in a browser, he would start a Cowork session from the home screen at claude.ai. Anthropic gave these directions on July 7, 2026, when it announced a beta rolling out over several weeks, starting with Max users and with more plans to follow. Anthropic points people who want the full experience to the Claude desktop app.